The treasurer of a nonprofit food bank receives a report saying its volunteer-scheduling assistant's organization spent "184250" on Claude, with no unit and no breakdown.

That figure came from the `amount` field of the Usage and Cost Analytics API's cost endpoint, which is in cents. A sum of 184250 means $1,842.50. To build a readable spending profile, the developer groups the read three ways and sums `amount` across the rows:

```
GET /v1/organizations/analytics/cost
  ?group_by[]=model
  &group_by[]=cost_type
  &group_by[]=token_type
  &starting_at=<UTC midnight>
  &ending_at=<UTC midnight>
```

The `token_type` grouping is the one that shows the prompt cache split in money terms, so the treasurer can see cached and uncached input as separate sums. The developer uses the same date range as the matching `/v1/organizations/analytics/usage` read and converts cents to dollars before display.